**Can I delete my 400 handler for fallback credit retries once everything uses `best_effort`?**

Keep it. Fallback credit (beta on the Claude API) has two redemption modes, and `best_effort` usually serves a retry at the normal price when the token fails. Continued responses, where the retry sends back the refused model's partial output, can still fail in two ways:

- The token fails on a continued response. `best_effort` returns a 400 on models that reject prefill, and `strict` returns a 400 as well.
- The refused request can't be continued at all. Sending a continuation returns a 400 in both modes.

The second case never yields a served response, so the reason `continuation_excluded` is never returned. Handle that situation as an HTTP error, with no branch for the reason value.